**Declaring a field required does not enforce it in three SDKs**

A `get_weather` tool may list `location` as required and still be handed input without it. With unbuffered streaming the Claude API does not check the argument, and in Java, Go and Ruby the SDK tool helpers let the omission pass as well. The affected styles of the beta Tool Runner are Java's annotated classes, Go's struct tags and Ruby's `BaseTool`. Either the tool's `run` code verifies its input, or the tool goes without `eager_input_streaming`, the flag that disables the server's buffering and validation.